An events agency runs three kinds of sessions through one embedded web page: protected team calls, sessions with sign-up, and webinars. Its engineer asks which extra credentials each case needs, and what changes when the organizer starts the session.

For the Zoom Meeting SDK Web Component View, which embeds a Zoom meeting in a web page, the partner-built Zoom plugin's skill in anthropics/knowledge-work-plugins lists four conditional authentication parameters for `client.join()`. All four are strings.

| Parameter | When required | Meaning |
|---|---|---|
| `password` | If set | Meeting password |
| `zak` | Starting as host | Host's ZAK token |
| `tk` | Registration | Registrant token |
| `userEmail` | Webinars | User email |

The skill warns that `password` is spelled entirely in lowercase. The engineer adds whichever of these applies alongside the four values that are always required: `signature`, `sdkKey`, `meetingNumber` and `userName`.